**Logging the arguments of a server tool call in Java**

*I'd like to print what Claude passed to a tool, but the block I get is a `ServerToolUseBlock` and I can't see how to get a plain map out of it.*

Use the underscore accessor and convert its value. In the non-beta part of the Anthropic Java SDK, neither `ServerToolUseBlock` nor `ToolUseBlock` has an `.input()` method, and both are read the same way:

```java
block._input().convert(Map.class)      // generic map
block._input().convert(MyInput.class)  // your own type
```

For logging, the `Map.class` form is enough. When you want a typed object, pass your own class, with one condition: `MyInput` must either be a Java record or have `@JsonProperty` on its fields. Here `block` is the `ToolUseBlock` or `ServerToolUseBlock` itself.